**We switched the `model` on a long-running agent, and the same conversation now gets rejected over async tools. What are our options?**

The new model doesn't support async tools, so the Messages API returns a 400 containing `does not support async tools`. A request counts as using them if it has the wait tool, a running result, or a late result.

You can move to a model that supports async tools. To keep the new model instead, turn the async calls into ordinary calls: end each running call, replace its first result with one final result, and delete its late results. Then remove the wait tool from `tools`, along with any `tool_addition` or `tool_removal` block that refers to it. Removing the wait tool invalidates the prompt cache from the start, and with thinking blocks the edits can fail the prefix check.